**Q: If I share a Claude Code artifact, does my name show up on it? I'm thinking of posting a public link and want to know what strangers will see.**

It depends on who's looking at the artifact, the claude.ai page Claude Code published for you.

Signed-in viewers from your organization see your name. It's in the title menu when the artifact is shared within your organization, and in the page header when the artifact is public.

Other viewers of a public link see your username only if you've added the artifact to your Claude profile. If you haven't, they see this text in place of your name: `Content is user-generated and unverified.`